A policy writer has had Claude Desktop, connected to Claude for Government, open for three days. Each morning she looks at the sidebar, expecting her conversations from the browser version to show up on their own.

The import from Claude for Government Web, the web app, is something you start yourself, whenever you are ready. In Claude Desktop, she opens **Settings**, goes to the **Import & export** page, and clicks **Import…**. That opens the import dialog, where she signs in to Claude for Government Web, fetches her export, and reviews what will be added.

Since the timing is hers, she can first confirm that Claude Desktop is 4.29.0 or later, that about 10 GB of disk space is free, and that her work email in Claude Desktop matches her web app account.